TTFT stands for time to first token, where a token is the smallest individual unit of a language model. It is a performance metric covering the interval from the moment a model receives a prompt to the moment it generates the first token of its output. Four factors that can influence it for a model such as Claude are model size, hardware capabilities, network conditions, and the complexity of the prompt.